**Questions and answers about tokens and Claude usage**

**What unit does Claude use to measure usage?**
Tokens, which are chunks of text that each carry a numerical ID. Anyone watching an API bill or wondering when a rate limit will arrive is dealing with a token count.

**Are tokens only about what gets sent in?**
No. A language model's reply is also a list of token IDs, and that list is decoded back into readable text.

**Why not make every character a token?**
The count would balloon. "The tokenizer rocks." takes 20 tokens when split by character, which makes processing slow and expensive.

**Then why not one token for every word?**
That split costs only 4 tokens for the same sentence, but the model would have to learn an enormous vocabulary to recognize niche words such as "tokenizer." Splitting into words or subwords costs 5 tokens, `[The] [ token] [izer] [ rocks] [.]`, and needs fewer specialized entries.

**What happens to a token after it is sent to the model?**
It becomes an embedding, a list of scores across many dimensions. As an illustration, the text "Hi" becomes the token `[ 13347 ]` and then a vector such as `[ 0.12, -0.48, 0.91, …, 0.07 ]`. What those numbers capture plays a large part in how the model interprets the input and chooses the tokens of its answer.